After a build pipeline for a board-game rules assistant was given a guardrail denying `aws-external-anthropic:Create*`, `Update*`, and `Delete*`, the team considered its monitoring exports frozen. A week later, a pipeline step with broad permissions detached a workspace from one of them.

Those wildcards leave a gap for telemetry destinations on Claude Platform on AWS. The actions that add and remove workspaces begin with `Add` and `Remove`, so a policy denying the three patterns still allows them. Blocking every write route under `/v1/organizations/telemetry_destinations` takes a deny on six actions:

```json
{
  "Effect": "Deny",
  "Action": [
    "aws-external-anthropic:CreateAccountTelemetryDestination",
    "aws-external-anthropic:UpdateAccountTelemetryDestination",
    "aws-external-anthropic:DeleteAccountTelemetryDestination",
    "aws-external-anthropic:TestAccountTelemetryDestination",
    "aws-external-anthropic:AddTelemetryDestinationWorkspace",
    "aws-external-anthropic:RemoveTelemetryDestinationWorkspace"
  ],
  "Resource": "*"
}
```

The `Get` and `List` telemetry destination actions are not in this statement, so it leaves read access as it was.